**Q: Say I ask the product-legal triage skill for an answer and mention I'll drop it into a company-wide channel. Does it just stamp a privileged header on it and move on?**

It is told not to. The `is-this-a-problem` skill in Anthropic's anthropics/claude-for-legal repository includes a destination check that runs before output is produced. If you have named a destination, Claude is to ask whether it sits inside the privilege circle, meaning the recipients with whom sharing keeps the protection intact. According to the skill, public channels, company-wide lists, counterparties or opposing counsel, vendors and clients (for work product) waive that protection. When the destination looks outside the circle, Claude is to flag it and offer a privileged version for legal only, a sanitized version for the broader channel, or both, rather than silently applying a header that won't protect the text there.